**How many rows to expect when grouping by cost code**

Three cost codes with usage or cost, plus some usage with no value, yield four rows: one per value and one for the usage with no value. That is the shape of a beta Usage and Cost Analytics API report that an eligible Claude Enterprise organization groups by `tags.claude_apps[cost_code]`. An amount of 25000 means $250, since the unit is cents. To learn which value a row belongs to, look in its `group`:

```json
{ "tags": { "claude_apps": { "cost_code": "CC-4410" } } }
```